Whether Claude works in the browser for the people in an Enterprise organization is a decision that rests with that organization's admins. Anthropic gave Enterprise admins control over whether the product is on for their organization, and said so when the product came out of beta on all paid plans. The product that this control governs is Claude in Chrome.